A magazine editor wants a freelancer to see each suggested cut and addition in a Word draft, with a name and date attached, rather than receive silently altered copy. Anthropic's docx skill describes how such tracked changes are written in the document's XML. Text lives in runs, the `<w:r>` elements. A run being added is wrapped in `<w:ins>`, and a run being removed is wrapped in `<w:del>`. Either wrapper carries three attributes: `w:id`, `w:author` and `w:date`. One detail differs for removals. Inside `<w:del>`, the element holding the text is `<w:delText>`, not the `<w:t>` used elsewhere, so marking a cut means renaming the text element as well as wrapping the run.